Will Ruby code see an error right away when the Claude API answers with a 409? Under default settings, the Anthropic Ruby SDK tries the request again first, because 409 Conflict is on its list of errors to retry. The list also has 408 Request Timeout, 429 Too Many Requests, any 5xx server error, timeouts and connection errors. One response header takes precedence over the status: `x-should-retry`. A 409 that arrives with the header set to `false` is not retried, and a value of `true` tells the SDK to retry.